**Q: My impression is that the Agility CMS connector for Claude mostly just reads content. Is that the extent of it?**

No, it writes as well as reads. According to its Claude marketplace listing, the Agility CMS MCP server has 27 tools covering the full authoring and publishing workflow. The listing groups the work this way:

- Discovering instances, locales, containers and sitemaps
- Inspecting or changing content models, component models and page templates
- Retrieving, creating, updating, publishing or deleting content items across multiple locales
- Composing pages from zones and modules
- Uploading, browsing and removing media
- Moving items and pages through approval

What a given person can do still depends on their Agility account, since the server inherits that account's permissions and read-only users stay read-only.